**A "corrupted" report for a file that was only blank**

On an older Claude Code install, a report that `~/.claude.json` is corrupted could mean that the file was blank and had no backup. Those versions used the corrupted-file report for that case too. Newer versions give the blank-file case its own wording at startup: `Claude configuration file at <path> was empty and no backup holds anything: starting with defaults.` The older reporting applied to Claude Code versions before v2.1.318.